**A navigation error with two calls still waiting**

Consider a browser turn of `navigate`, `left_click` and `screenshot` in which the page never loads. The click was planned for a page that isn't there, so running it makes no sense. Report the `navigate` failure with `is_error: true` and your own description of the error. Skip the click and the screenshot, and answer both with `is_error: true` plus `Not executed: an earlier action in this turn failed.` This procedure is the halt rule of Claude's browser use tool (`browser_toolset_20260801`), and it applies to all blocks after the first failure in a turn.